**Our authorization server can't register clients on the fly. Does that rule out connecting our MCP server to Claude with OAuth?**

No. What you're describing is Dynamic Client Registration (DCR), the mechanism through which Claude can register itself with your authorization server. When DCR is available, Claude uses it to obtain a client identity on its own. DCR is not mandatory for an MCP (Model Context Protocol) server used as a Claude connector, though. If your server doesn't support it, there are other ways to give Claude an OAuth client identity. Anthropic's guide "Register Claude as an OAuth client" lists those alternatives, so pick one from there and keep your OAuth setup.